**Q: We're piloting Claude Desktop on third-party (3P). Can Claude do anything with websites in that setup, or is it limited to files and chat?**

A: It can work with web pages, in both tasks and Code sessions, and there are two ways to give it that ability. One is Claude in Chrome, Anthropic's browser extension, which lets Claude work in the user's own Google Chrome or Microsoft Edge. The other is the built-in browser, which adds a **Browser** pane to tasks and Code sessions. How you manage the app affects the choice: on 3P, Claude in Chrome is available only to organizations managed from the Enterprise Admin Console. If your configuration comes from MDM, a local file, or a bootstrap server, use the built-in browser.